Tone and variety on Claude Sonnet 5 are steered with instructions in the system prompt, because the request parameters once used for that purpose are rejected. A migration checklist for the Claude API should therefore include deleting three fields:

```text
temperature
top_p
top_k
```

Leaving any of them set makes a Claude Sonnet 5 request fail with a 400 error. This constraint is new for Sonnet-class models.